# Design note: a weekly SaaS pricing agent on Claude Managed Agents

**Goal.** The agent tracks prices and plan changes across every SaaS tool the company pays for, and its report is ready before stand-up.

**Platform.** The design uses Claude Managed Agents, Anthropic's suite of APIs for building and deploying hosted agents. Each run is a session, and in a session Claude works inside an isolated container that provides web search, bash execution and full file system access.

**Steps in one run.** A single run combines several capabilities:

1. The agent searches the web for current pricing pages, checks for plan tier changes and flags new features that might affect the company's contracts.
2. It runs a cost analysis in Python inside the sandbox.
3. It uses an Excel spreadsheet skill and writes an executive summary.
4. It posts a link to Slack and creates a review task in Asana.

**Connections.** Both deliveries in step 4 go through MCP servers. MCP is the Managed Agents building block for connections to services like Slack and Asana.

**State between runs.** The agent is given a memory store, which is a store that it reads before starting and writes to when it is done. At the start of a run, it checks what it found last week. At the end, it stores what changed. The reason for this choice shows in the report: next Monday's version can say "compute costs are 15% lower since last week" rather than listing the same static pricing data every time.